"It only lists a folder, so why is it asking me?" wondered Tomasz, a build engineer using Claude Code on a Windows workstation in Manual mode. Claude Code has a built-in set of read-only commands that run without approval in that mode, yet one such command stopped at a prompt when its argument pointed at the team's file server.

The argument was the reason. In Manual mode on Windows, a read-only Bash or PowerShell command still prompts when its arguments include a UNC path, the form of address that names another computer, such as `\\server\share\file`.

Shell commands have this check of their own. It is separate from the network-path check that Claude Code applies to file-reading tools such as Read, Grep, and Glob. Tomasz should expect the prompt in Manual mode whenever the shell command carries a UNC path, read-only or not.